**Streaming Claude from async Python code**

*Async app. What's the streaming syntax for the Claude API Python SDK?*

It has the same shape as the synchronous version, with three swaps: call `messages.stream()` on an async client, open it with `async with`, and read the text chunks in `text_stream` with `async for`. The request arguments (`model`, `max_tokens`, `messages`) stay as they are.

```python
async with async_client.messages.stream(
    model="claude-opus-5-6",
    max_tokens=64000,
    messages=[{"role": "user", "content": "Write a story"}]
) as stream:
    async for text in stream.text_stream:
        print(text, end="", flush=True)
```

In this example `async_client` is the SDK's async client, and each chunk from `claude-opus-5-6` is printed as it arrives.